# Worked example: replacing a cluttered Managed Agents memory store

A team runs a research agent on Claude Managed Agents with one memory store, the beta resource that preserves memories across sessions. All sessions write to it, and it has collected thousands of overlapping notes.

**Step 1: consolidate.** The team runs a dreaming session, which merges fragmented content and places the result in a separate new output store. The original isn't touched, so two stores now exist.

**Step 2: switch sessions.** New sessions attach the output store. Those that only look up shared reference material get `read_only` access, and `read_write` goes to sessions that add memories. Future growth is then easier to trace.

**Step 3: split by purpose.** Every store has its own limit of 10,000 memories. The team therefore adds a store for each user and one for project-specific context, and keeps the output store for shared domain knowledge. This lowers the chance that any one fills up.

**Step 4: retire the original.** Of the store operations (`create`, `retrieve`, `update`, `list`, `archive`, `delete`), two fit. The team wants the old notes frozen for now, so it archives with the Python SDK, where `client` is the API client and `store` is the original:

```python
client.beta.memory_stores.archive(store.id)
```

The store is now read-only, and new sessions can't attach it. No unarchive operation exists, which is why the sessions were switched first.

Deleting was the alternative. `DELETE /v1/memory_stores/{memory_store_id}` erases the store for good, together with every memory and every memory version, the immutable snapshots that record each change. It is available as `client.beta.memory_stores.delete()` in Python, `client.beta.memoryStores.delete()` in TypeScript and `ant beta:memory-stores delete` in the CLI.